A sheet-music archive's curator keeps a terminal open from morning to evening, asking Claude about composer biographies from the command line. Her setup script wrote an Okta token to disk once, when the shell started, and she wonders whether that is enough for such a long session.

For a long-running shell, the file needs refreshing. With Workload Identity Federation (WIF), the `ant` CLI gets its identity token from the file that `ANTHROPIC_IDENTITY_TOKEN_FILE` points to, and it rereads that file on each exchange of the Okta JWT for an Anthropic access token. Okta does not project a token into the runtime as Kubernetes, AWS or Google Cloud do, so keeping the file current is her job. She should run a timer that requests a new token from Okta's `/v1/token` endpoint and overwrites the same file. The next exchange by `ant` picks up the new contents.